**I last touched Claude's Files API when it needed the `files-api-2025-04-14` beta header. What does the Python surface look like these days?**

The Files API is out of beta, so drop the header and call `client.files`, which requires SDK 0.124.0 or later. Five methods cover file management: `upload`, `list`, `retrieve_metadata`, `delete` and `download`. The last three each take the file ID string as their argument:

```python
from pathlib import Path

client.files.upload(file=Path("report.pdf"))
client.files.list()

file_id = "file_011CNha8iCJcU1wXNR6q4V8w"
client.files.retrieve_metadata(file_id)
client.files.download(file_id)
client.files.delete(file_id)
```

Treat `download` as the special case, since it accepts only files that the code execution tool or skills created and not your own uploads. Uploading, listing and deleting are free; file content used in messages is billed as input tokens.